**I'm putting the MCP tunnel deployment into a CI pipeline. Do I need my own step to wait for setup, and another to clean up afterward?**

With programmatic access, neither. Deploy the Claude Platform MCP tunnel stack (research preview) to Kubernetes with:

```bash
helm install mcp-tunnel \
  oci://us-docker.pkg.dev/anthropic-public-registry/charts/mcp-tunnel \
  --version 2.1.0 \
  --namespace mcp-tunnel --create-namespace \
  -f values.yaml
```

The setup component, which fetches the tunnel token, generates a CA and registers it with Anthropic, runs as a Helm pre-install hook Job. Because it is a pre-install hook, `helm install` doesn't return until that Job finishes. When the Job succeeds, Helm deletes it without any action from you. This applies only to the programmatic-access path; with `setup.enabled: false` the setup component doesn't run.